A real-estate assistant lets agents discuss floor plan files with Claude over many turns. To keep storage tidy, its developer wrote a cleanup job that removes each file as soon as the first reply arrives, reasoning that the server now remembers the conversation.

The remembering is done by Message Threads, a beta of the Claude Messages API (header `message-threads-2026-08-12`) that stores a conversation so continue requests send only new messages. A thread holds files by reference. The stored conversation points to each file, so every file that the conversation uses must be kept available.

The cleanup job should run when the conversation is over, and it should spare files from early turns even though recent requests no longer mention them. Those early turns also return during a replay: after a 404 `thread_not_found`, the assistant sends the full conversation again with `"thread": {"type": "create"}`.